A retail chain's IT manager, Callum, has two catalogs of Claude plugins. One holds conveniences that staff may remove, and the other holds tools that must stay switched on. He wants both to arrive without users clicking anything.

Claude Desktop on 3P covers this with two values of `installationPreference` in a plugin marketplace entry. With `"auto_install"`, every plugin installs automatically, including plugins added later, and a plugin that a user uninstalls stays uninstalled. With `"required"`, every plugin installs automatically, and users can't uninstall or disable it.

With either value, Claude Desktop leaves out any plugin whose archive has no `sha256`. Some marketplaces behave as `"available"` unless pinned, by a full commit SHA in `ref` or by `manifestSha256` for a `url` source. The plugins' hooks and programs run on every device without asking the user, so without a pin whoever can change the marketplace decides what runs.